A mobile developer is moving to another team, and IT resets the desktop assistant on her machine. During coding sessions, she had signed in to a couple of plugin servers and typed in secret values that the plugins needed. She asks whether the reset took care of those.

It didn't. In Claude Desktop on third-party (3P), sign-ins to plugin servers made in Code, and secret plugin settings entered there, are kept in Claude Code's own credential store. They stay after a device reset unless they're removed separately.

Claude Code in the terminal uses the same credential store, which she should keep in mind before she clears anything from it. Sign-ins to plugin servers made outside **Code** are a separate matter: on macOS, they stay in the login keychain, and she ends them by disconnecting each server first or by revoking them at the server's authorization server.